**How to upload the Claude Office add-in manifest in the Microsoft 365 Admin Center**

The `claude-for-msft-365-install` plugin, published in Anthropic's `anthropics/financial-services` repository, configures the Claude Office add-in to call an organization's own cloud instead of Anthropic's API. Its `/claude-for-msft-365-install:setup` wizard produces a customized `manifest.xml`, and the wizard's final step has the admin upload that file.

1. Open `https://admin.cloud.microsoft/?#/Settings/IntegratedApps`.
2. Choose **Upload custom apps**.
3. Set App type to **Office Add-in**.
4. Choose **Upload manifest file (.xml) from device** and select `manifest.xml`.
5. Decide on the Users screen who receives the add-in.
6. Choose **Accept permissions**, then **Finish deployment**.

The Admin Center validates the manifest as it is uploaded. An error at that point should already have been caught when the manifest was generated, because the wizard validates the file then. The wizard's remedy is to re-run `npx office-addin-manifest validate`. The manifest-generation step writes the check in this form:

```bash
npx -y office-addin-manifest validate manifest.xml
```

Users do not necessarily see the add-in the moment **Finish deployment** is chosen. Propagation takes up to 24 hours, although it is usually much faster. Once it lands, the add-in shows up under **Home → Add-ins** in Excel, Word and PowerPoint.